**Two ways to stop second-model consultations in Claude Code**

When the goal is only to stop Claude from consulting Claude Code's deprecated advisor model, pick **No advisor** in the `/advisor` picker or type `/advisor off`. When the goal is to remove the tool completely, so that a saved `advisorModel` setting is disregarded, `/advisor` cannot be run, and launching with `--advisor` is allowed but does nothing, use an environment variable instead:

```
CLAUDE_CODE_DISABLE_ADVISOR_TOOL=1
```